# Troubleshooting: "I Brought a Conduct Problem to the MCP Governance Working Group and It Won't Rule on It"

**Symptom.** You asked the Governance Working Group (WG) of the Model Context Protocol (MCP) project to act on a specific incident or a conflict between people, and the group treats the request as out of scope.

**Cause 1: the request is an individual Code of Conduct report.** The WG looks after the policy and leaves the cases to others. Receiving, investigating, and adjudicating individual incident reports all fall outside its purview. Its planned connection to incident handling is statistical: after the reporting and handling path is formalised, the body that deals with incidents will pass the WG aggregated, anonymised trend reports, which the group will use when it revises policy.

**Cause 2: the request is a dispute that the Code of Conduct does not cover.** Charter v0.1 explicitly excludes maintainer disputes and interpersonal conflict resolution outside the Code of Conduct. Scoping a possible escalation path is a candidate future deliverable. Taking on the resolver role is not.

**What the group can do.**

- *Fix the policy text.* Drafting, revising, and maintaining the Code of Conduct is in scope, and so is the adjacent documentation on reporting and escalation. If those instructions are unclear, that is a problem for this WG. A content revision needs WG consensus and then approval from Core Maintainers.
- *Surface a community concern.* Contributors and observers alike can post in `#governance-wg` or speak at the monthly working session. The WG's Lead takes concerns that need Core Maintainer attention to the monthly meeting of Core Maintainers plus Working Group and Interest Group leads.

**Limit.** The WG surfaces concerns in an advisory, non-binding capacity, so raising one does not produce a ruling from the group.